To learn which chats an uploaded file ended up attached to, call the Claude Compliance API with the file's tagged ID:

```
GET /v1/compliance/apps/chats/files/{claude_file_id}
```

The upload record in the activity feed cannot always answer this question. A `claude_file_uploaded` activity names a chat only if that chat was known at the moment of upload. When the file is uploaded first and attached later, the chat field, `claude_chat_id`, is null.